With Lawve AI, a plugin from the Claude marketplace, a user can search a catalog of legal AI skills from inside Claude. The purpose of the search is to locate the skill that fits the task at hand. The plugin's listing says that the user can also preview that skill's instructions, which it describes as practitioner-authored.